To choose a model for a bridge-inspection report drafter, an engineer runs identical requests against five Claude models, changing nothing except the model ID. A reviewer doubts that the comparison is even.

The requests never set `effort`, the parameter that steers how much the model thinks, so each model used its own Claude API default. Claude Fable 5.1 and Claude Fable 5.2 ran at `high`. Claude Opus 5.6, Claude Sonnet 5.6 and Claude Haiku 5.5 ran at `medium`. Setting `effort` explicitly to the same value on all five removes that difference.

The finished product need not hold one level for a whole session either. Per-message effort changes the level partway through a conversation and leaves the prompt cache valid, so a session on Claude Fable 5.1 could begin at `medium` and move to `high` for a difficult structural question.